An old manufacturing firm numbers its internal network from public IPv4 space it has owned for decades. Network engineer Sakura sets up a cloud gateway for Claude Code on one of those internal addresses, and `/login` won't accept it.

By default, Claude Code's `/login` connects to any gateway on a private address and to nothing else, so a gateway on a publicly numbered address is turned away even when it is internal. The setting `gatewayInternalNetworks`, unset by default, declares the public IPv4 blocks that the organization numbers its internal network from, so that `/login` accepts a gateway there. It requires Claude Code v2.1.268 or later and is read only from a managed source on the machine, such as `managed-settings.json`:

```json
{
  "gatewayInternalNetworks": ["203.0.113.0/24"]
}
```

Sakura must substitute her own block, because Claude Code refuses documentation ranges like this one.